**Q: Chamelio connector for Claude: what does it do, in short?**

It does three jobs for an in-house legal team that uses the Chamelio platform. First, it lets Claude search the team's contract repository. Second, it lets Claude track legal requests that already exist and start new ones, such as a request for a non-disclosure agreement (NDA). Third, it lets Claude hand complex questions to Chamelio's own AI legal agent. Someone might ask Claude to find a particular agreement, then ask which NDA requests are still waiting on legal review, then pass a comparison across several contracts to the agent. Each of these actions runs as the signed-in Chamelio user.